`ExpiresAt` on `FileMetadata` reports when a Claude Files API file expires. In the Anthropic C# SDK, using `client.Files` with no beta header (12.41.0 or later), it is `null` for a file that has no expiry. Requests that send the older beta header `files-api-2025-04-14` receive the field only when an expiry is set. Below, `temporary` is the `FileMetadata` returned by an upload.

```csharp
Console.WriteLine($"{temporary.ID} {temporary.ExpiresAt}");
```